**How do I take a built-in tool away from Claude during plugin evals?**

*My Claude Code plugin's eval suite should run without one of the built-in tools. Can I do that for the whole suite, or just one test?*

You can do either, on Claude Code v2.1.299 or later. To remove a built-in tool from every case in a `claude plugin eval` run, pass the tool's exact name to `--disallow-tools`:

```bash
claude plugin eval . --disallow-tools Agent
```

To remove it from a single case only, leave the flag off and list the tool's name in that case's `disallowed_tools` field. A case is one test prompt plus its graders.

Put the target (the `.` above) before `--disallow-tools`. The option takes a list, so it would read a target that follows as another tool name.